# How to Prepare a 1099 Vendor List with tax-season-organizer

These steps follow gotchas.md, the reference file of the tax-season-organizer skill in Anthropic's small-business plugin. They describe what the skill tells Claude to do when assembling a list of vendors who may need a 1099-NEC form.

**1. Pull every vendor paid USD 600 or more.** Do not filter on the QuickBooks "1099 eligible" tag alone, because many QuickBooks users never set it. Mark which vendors are eligible per QuickBooks and which are flagged by category heuristics, and leave the final call to the accountant. The file holds that silently missing contractors is worse than over-flagging.

**2. Flag lookalike payees without merging them.** Two similar names may belong to different people, or to one person's sole proprietorship and LLC. Show each amount and the combined total, as in the file's sample: "These look like they may be the same person — confirm before filing: Bob Smith (USD 1,200) | Robert Smith Design (USD 800) — combined would be USD 2,000".

**3. Note PayPal and Stripe overlap.** Contractors paid through those platforms may already receive a 1099-K from them. Do not instruct the user to file 1099-NECs for all such contractors. Ask the accountant to confirm whether a 1099-NEC is also needed, since some accountants handle double-reporting differently.

**4. Keep "Inc." vendors on the list.** The file says corporations are generally exempt from 1099-NEC requirements, with S-corps and some professional corporations as exceptions. A name containing "Inc." is therefore no ground for automatic exclusion. Attach a note about the general exemption and its exceptions, and send the entry to the accountant for confirmation.